Endpoint reuse is limited in Claude Tag federated agent access: a registered address can be connected as a gateway or as an authorization server, but not as both. An authorization server's audience address stays listed in the **Gateways** table after you remove the server. It frees its place among the 5 registered addresses only when you remove it from that table too.